**`api_key_requester_unconfirmed` (Claude API)**

`api_key_requester_unconfirmed` is a Claude API Organization error with HTTP status 403. It indicates that the API could not confirm the request came from the caller's organization, and so it refused a change to an API key. Sending the same request again is safe. If the error keeps appearing, the caller should contact Anthropic support and provide the `request_id` from the error response.

```
error_code: "api_key_requester_unconfirmed"
```